**When referenced files live with the inputs**

Suppose the eval inputs sit in a folder of their own and one record refers to a file stored in that folder. Results pages in the `claude-api` skill's eval tooling confine data-derived paths to the flow directory, but here the permitted area is the directory the inputs came from. The file can be read, inlined or linked provided it is a regular file resolving there; URLs, absolute paths, `..` and symlinks are still turned away. This variation applies to one kind of custom page, the inputs review page.